Adapting Sign in with Claude code (Claude Platform, beta) to another kind of client mostly changes what identifies the app to `auth.claude.com`. A public client, which has no client assertion, drops two fields along with the function that reads the assertion file. An app holding a client secret swaps those same two fields for `client_secret`. The pair in question is `client_assertion`, which carries an identity provider's short-lived JWT, and `client_assertion_type`, set in the examples to `urn:ietf:params:oauth:client-assertion-type:jwt-bearer`.